A market-research tool has a chat box and, beside it, a Stop button that does nothing yet. Analysts sometimes notice halfway through that they asked about the wrong company, and they have to wait while the agent keeps working. Claude Managed Agents has an event type for each control. Text typed into the chat box is sent to the session as a `user.message` event. The Stop button should send a `user.interrupt` event, which interrupts the agent while it is running.

Both events go to the same endpoint, `POST /v1/sessions/{id}/events`, which the Python SDK exposes as `client.beta.sessions.events.send(session.id, events=[...])`. The two differ in purpose: `user.message` gives the agent user input, and `user.interrupt` cuts in on work in progress. An analyst's corrected question is ordinary user input, so it travels as another `user.message`.